**Q: For `channelId` on a HubSpot social post in canva-creator, I just put `INSTAGRAM`, right?**

That is not the value it takes. In the HubSpot staging reference of the canva-creator skill (Anthropic's small-business plugin), `channelId` is the HubSpot Social account ID, not the platform name. To find it, Claude retrieves the connected social accounts:

```
GET /marketing/v3/social/channels
```

It then matches the account by its `type`, which is `INSTAGRAM`, `FACEBOOK`, `TWITTER` or `LINKEDIN`, and uses that account's `id` field. For an Instagram post, `INSTAGRAM` is the `type` Claude searches for, and the matching `id` is what goes into `channelId` in the post request.